A systems administrator reviewing a role's organization-wide permissions sees strings of very different styles and wonders how to classify them. She retrieved them with the `anthropic_beta_rbac_role_permissions` data source in the Anthropic Terraform provider (public beta), where each permission has an `action` and a `resource`.

The vocabulary of `action` follows the resource. When the resource is an `organization`, the grant carries one of three kinds of action. The first is a product-feature entitlement, for example `chat`. The second is an admin-panel permission entitlement, whose names follow the pattern `permission_*`. The third is a blanket capability-access mode, either `capability_access_all` or `capability_access_all_ga`, each of which covers multiple product-feature entitlements at once. For organization grants, she can place every action string in one of those three groups.